# Code review: a Kubernetes `spawn-runner` hook for Claude Code runners

A teammate submits a `spawn-runner` hook, the script that an orchestrator runs to start each on-demand self-hosted Claude Code runner. The runners sit behind the self-hosted Agent Proxy, which is in public beta. The hook stores the runner's starting secret with this command, and creates the Job afterward:

```bash
kubectl create secret generic "$NAME" \
  --from-file=environment-secret="$CLAUDE_RUNNER_WORK_ORDER_FILE" \
  --dry-run=client -o json \
  | kubectl -n claude-runners create -f -
```

**Comment 1: the order is reversed and the Secret has no owner.** The `--from-file=environment-secret=<file>` and `--dry-run=client -o json` parts are right. The hook should create the Job first, though, and then add that Job to the manifest's `ownerReferences` between the two `kubectl` commands. The owner has to be set before the Secret exists. With the Job as owner, Kubernetes removes the Job and the Secret together.

**Comment 2: `$NAME` is used unchecked.** Every value that the hook writes into a manifest or a command needs a check of its shape first. When a check fails, the hook should print a fixed message and keep the failure retryable.

**Comment 3: drop the host mount.** The change description proposes a `hostPath` mount so that the runner can use a socket on the node. A session runs as the runner's user, and runners in Kubernetes or Docker must not mount a host socket or folder. They must not use the host's network either. Runners on a VM are shielded differently: the lines `TemporaryFileSystem=/run:ro` and `PrivateTmp=yes` in the example runner unit hide host sockets under `/run` and `/tmp`, and the user stays out of groups such as `docker`.